**How retrieved text reaches Claude**

For Claude to answer from the particular information in a knowledge base, the relevant text is placed in front of it together with the question. Suppose a user asks, "How many bugs did engineers fix this year?" and the best-matching chunk is a section on software engineering. The application joins that chunk and the question into one message for Claude. In a RAG (retrieval-augmented generation) pipeline, this combined input is the final, or enhanced, prompt.